**Q: We run a local agent against a stdio MCP server and want events the moment they happen. Which mode fits, and what's the catch?**

Push delivery fits that setup. SEP-3415, the Model Context Protocol (MCP) Events extension proposal created 2026-10-05, defines push as `events/stream`, a long-lived request that delivers events as notifications. It gives low latency for stdio servers, local agents and HTTP clients that can hold a stream open. The catch falls on the server, which has to keep a connection per subscription. Scale-to-zero deployments and connection-capped deployments cannot do that, so they need to look at the other two modes, poll and webhook. Modes are advertised per event type, so confirm through `events/list` that the event type supports push.